A developer at a verified organization who wants to influence how much Claude Mythos 5 thinks works through one setting, and on the Claude API that setting starts at `high`. The setting steers, while the model makes the decision about how much thinking to do. The setting is the effort parameter, and the behavior that it steers is called adaptive thinking, which is always on for Claude Mythos 5.